When your OTLP endpoint rejects spans from the Claude API, the reason shapes the status code you see for the OpenTelemetry destination. A refusal of the request itself, perhaps over its size or format, likely shows up as a 4xx status outside 401, 403, 404, 408, and 429. Overload, rate limiting, or an error at the endpoint is the likely story behind status 408, 429, or 5xx.